During review of a newsletter platform's agent, someone spots that the handler mails a campaign as soon as the tool's name shows up on the stream:

```ts
if (event.type === 'agent.custom_tool_use' && event.name === 'send_campaign') {
  // sends immediately
}
```

The agent runs on Claude Managed Agents, and this TypeScript code lives in the orchestrator, the process that reads the session's SSE stream and executes custom tool calls with its own credentials.

A condition is missing. An `agent.custom_tool_use` event has an `evaluated_permission`, and running the call straight away is right only when the value is `allow`:

```ts
if (event.type === 'agent.custom_tool_use' && event.name === 'send_campaign' && event.evaluated_permission === 'allow') {
  // run the call, then reply with user.custom_tool_result
}
```

Events evaluated as `ask` or `deny` must not fall into this direct-execution branch. They need handling of their own, written separately from the code that sends the campaign.